Two of the three ways to investigate a slow Claude API application cost nothing in API charges. Existing timing logs can be read at no charge, and so can the code that builds requests and drives the agent loop, which is why those two are consulted first and in that sequence. Only after them does paid measurement come into play, and only with a yes to the spend. That third, billed step is the timed baseline run.